Chat, commands, transcription, live streaming and recording look like separate features of the Zoom Video SDK, as do video subscription, audio processing, screen sharing, raw data capture and raw data injection through virtual devices. The Video SDK Linux guide in the Zoom plugin for Claude lists all ten as following a single architecture. Each is built by fetching a helper, implementing a delegate (a callback interface that receives events), and then subscribing, which the guide calls "The 3-Step Pattern for ANY Feature."